The Admin API (beta) supports three operations on Claude Enterprise project tags when called with a key that has the `read:project_tags` and `write:project_tags` scopes. It can list the organization's tags, add values to a tag's list of values, and set the tags on a project. It cannot create tags, archive values, or create projects. A tag here is a reporting category such as `cost_code`, and a value is a code such as `CC-1042`.